**Q: We'll have a bunch of vaults, some for staging and some for prod, and I'd love to tag them somehow. Is there a field for that, and how much can I stuff in it?**

Use `metadata`. When you create a vault (a credential store for agent sessions in the Claude API's Managed Agents beta) with `POST /v1/vaults`, you can pass this optional body parameter as a map of arbitrary string key-value pairs that get attached to the vault:

```json
{
  "display_name": "Example vault",
  "metadata": {
    "environment": "production"
  }
}
```

Three limits apply. A vault takes at most 16 pairs, each key can run up to 64 characters, and each value up to 512 characters. Values are strings. The map is returned in the `metadata` field of the `BetaManagedAgentsVault` response.